**Opus 5: turning off extended thinking in the Code tab**

Opus 5 needs two settings before extended thinking turns off in Claude Desktop's Code tab. First, set `MAX_THINKING_TOKENS` to `0` in a saved local environment or the local environment editor. Second, select effort `high` or lower before you start the session. In the current layout, the level is chosen in the model picker under **Effort**. A session that you started at a higher level has to be replaced with a new one at `high` or lower.

```
MAX_THINKING_TOKENS=0
```